**`client.messages.create` appears twice in a hand-written Claude agentic loop**

`client.messages.create` is called in two places in a Python agentic loop: once before the `while` statement, and once at the end of every iteration, where it reassigns `response`. Anthropic's tool-using agent tutorial passes `model="claude-opus-5-6"`, `max_tokens=1024`, the `tools` array and the `messages` list to both calls, so tool definitions accompany every request.

```python
response = client.messages.create(
    model="claude-opus-5-6", max_tokens=1024, tools=tools, messages=messages
)

while response.stop_reason == "tool_use":
    # run tools and append to messages
    response = client.messages.create(
        model="claude-opus-5-6", max_tokens=1024, tools=tools, messages=messages
    )
```